**CSRF protection, credentials and expiry in a Zoom App's OAuth callback**

Guarding a Zoom App's OAuth callback against CSRF means checking that the `state` Zoom sends back equals the one saved in the session, and rejecting a mismatch with status 403 and the text "Invalid state". The callback also needs app settings, read from `ZOOM_APP_CLIENT_ID`, `ZOOM_APP_CLIENT_SECRET` and `ZOOM_APP_REDIRECT_URI` in the environment, and it stores the token's expiry as `Date.now() + expires_in * 1000`.

```javascript
if (state !== req.session.state) {
  return res.status(403).send('Invalid state');
}
```

All three appear in the sample `app.get('/auth', ...)` handler from the Zoom Apps SDK OAuth reference in the partner-built Zoom plugin.